**I assumed a Claude Code plugin's npm source could be a git repository or a folder, the same as a published package. Can it?**

It cannot as of Claude Code 2.1.286. That version changed plugin installs to refuse npm sources that are git repositories or folders, so an install that uses either kind as its npm source is turned down. The release also set a rule for a plugin's dependencies: Claude Code installs them only from registry packages. Plugin authors therefore have two things to check for 2.1.286, namely that the npm source is neither a git repository nor a folder, and that each dependency comes from a registry package.